In Anthropic's guide "The AI Investment Firm", the reconciliation agent takes three steps for each break, a break being a mismatch left after code has matched positions, trades and cash. It checks how similar breaks were resolved before, it opens a case, and it drafts the follow-up. This is part of the guide's middle-office operations use case on reconciling positions and investigating breaks.